growth-pulse, a skill in Anthropic's Small Business plugin, produces one page that answers whether a business's growth engine is working and what to do about it this week. The skill states its deliverable directly: "The story is the deliverable here — not the dashboards." Its reason is that owners describe pulling numbers from three dashboards and then trying to work out the story themselves.